**Our team builds on AWS and a sister team is on Google Cloud. I was told Managed Agents vaults only work on the first-party Claude API. True?**

That's not correct. Vaults, which store per-user credentials for third-party services so that a Claude Managed Agents session can reference them by ID, are offered through the Managed Agents API on three platforms:

- Claude API
- Claude Platform on AWS
- Claude Models on Google Cloud (Anthropic managed)

The status is beta on all three, and the required beta header is `managed-agents-2026-04-01`. Your team can use vaults on Claude Platform on AWS, and your colleagues can use them on Claude Models on Google Cloud (Anthropic managed). Check that each team is on the offering with that exact name.